`advisor_redacted_result` is the block in which the advisor tool's advice comes back in `04_advisor.py`, the Building blocks advisor demo in `anthropics/cwc-workshops`. In that demo Haiku 5.5 is the executor (the model on the request) and Opus 5.5 is the advisor. On the 5.5 models the advice is encrypted, so only the executor can read it. The developer's code passes the block back unchanged.